**Q: Tried to open a stopped session in Claude Code agent view and got a refusal message. The same conversation is open in another session that's running. Bug?**

No, that refusal is intended. Claude Code v2.1.203 changed this case: opening a stopped session whose conversation is already open in another running session began to be refused with a message. Before that release, the attempt failed the row instead.

Both conditions matter here: the session you're opening is stopped, and its conversation is open in a different session that is still running. Agent view is the screen opened with `claude agents` that lists background sessions as rows, and it is in research preview.